**Q: I keep seeing "Projects" in Claude Code. Is that just a folder for my sessions?**

It's more active than a folder. A project in Claude Code Projects, which is in public beta on Pro, Max, Ultra, Team, and Enterprise plans, is one ongoing conversation in which Claude coordinates a stream of related work. You tell Claude what needs doing, and it starts a thread for each task.

Those threads run in parallel as cloud sessions, unless you let Claude run one on your computer, and they share the same repositories, instructions, and memory. In practice you hand over related tasks in a single conversation, and Claude does the work of splitting them into threads and running them side by side.